Most data teams likely already have conventions for how analysis is done, but those conventions usually stay in someone's head, according to Anthropic's data team. To have Claude apply them as consistently as a data scientist would, the team wrote its own down as markdown instruction files for forecasting, cohort and retention analysis, funnel analysis, charting and analytical writing, among others. It mounted them in its Claude Tag agent in Slack next to the knowledge skill about tables and the semantic layer, and its August 2026 article calls them analytics or runbook skills.